**Can I delete my dummy lookup tool?**

*My app fetches passages first, then forces Claude to call a stub tool that just hands them back, because I thought citations required a tool result.*

On the Messages API, you can remove it. A `search_result` block, which holds your text plus a source and title that Claude can cite, is valid directly in a user message's `content` array. Put the passages and the question in one message, set `citations.enabled` to `true` on each result (it is off by default), and a single request returns the cited answer.

Keep the tool if the code targets Managed Agents. That product accepts `search_result` blocks only in tool results, and its `agent.message` events don't include citations.